**Q: We run Claude Code against Microsoft Foundry. What's the right way to get cloud creds into the dev container? I was going to bind-mount the credentials file.**

Skip the mount. When Claude Code uses Amazon Bedrock, Google Cloud's Agent Platform or Microsoft Foundry, it authenticates with your cloud provider credentials, and in a dev container those should arrive as environment variables. There are three routes: `containerEnv` in `devcontainer.json`, a Codespaces secret, or your cloud's workload identity.

Credential files from the host are host secrets and should stay out of the container. If Claude Code runs with `--dangerously-skip-permissions`, the container does not prevent a malicious project from exfiltrating anything accessible inside it, so prefer short-lived tokens where you can.